The owner of an online plant shop wants an agent to write a stock report each morning. Nobody will be at a keyboard to tell it to begin, so the instruction must be stored in advance.

Scheduled deployments in Claude Managed Agents (beta) handle this with initial events. A deployment requires at least one, either a `user.message` or a `user.define_outcome`, and it starts each session's work. In the Python SDK, the events go in the `initial_events` argument of `client.beta.deployments.create`:

```python
initial_events=[
    {
        "type": "user.message",
        "content": [{"type": "text", "text": "Write the morning stock report."}],
    },
],
```

If the shop's developer defines the deployment in a file for `ant apply` instead, the text below the frontmatter becomes that `user.message`. The sentence "Write the morning stock report." would then simply be the body of the file.